Two days after month end, accountant Giorgos totals Claude spend by charge code and can't tie it to the invoice. A busy design project also shows almost nothing.

His figures come from the Spend by project report (Organization settings > Usage), grouped by project tags, which are in beta on Claude Enterprise plans and label projects with the company's codes. Amounts in this report may not match the invoice. They're shown after the organization's discount and before credits, and recent numbers can change until about a week after month end. Giorgos should pull the report again once that week has passed, while still allowing for a difference from the invoice.

Seats can explain the quiet project. Usage covered by seats isn't counted, so a project used mostly on seats may show little or no spend even when people work in it daily.